"Create key" on the API keys page at admin.claude.com makes a parent-level API key in Claude centralized management, which is in beta on Enterprise plans. It requires at least one Claude Enterprise organization under the parent. After selecting it, the admin names the key, selects its scopes, selects "Create", and then selects "Copy key". The resulting key works across every organization under the parent. It can't be viewed again, so it needs to be stored somewhere safe.